**Key scope and copies on `GET /v1/compliance/activities`**

`GET /v1/compliance/activities` in the Claude API's Compliance API returns copies according to the key making the request. A copy is the record kept for each organization when an activity, such as some sign-ins, applies to several organizations. A key restricted to one organization returns that organization's copies. A key for the parent organization never returns copies, and filtering the request by `organization_ids[]` does not change that.